**Q: Some rows in my Claude Enterprise connector report show an unreadable ID where the name should be. How do I tell what they are?**

In results from Get Connector Usage (`GET /v1/organizations/analytics/connectors`, beta, `read:analytics` scope), some rows carry an opaque connector id in `connector_name`. For those rows, read `connector_display_name`, a human-readable name resolved at request time from your organization's connectors, including ones that have since been removed. It can be null, for example when the id cannot be resolved. Keep `connector_name` as the row's key, since it stays the stable value for sorting and pagination. A `connector_name` filter also matches these rows by display name:

```bash
curl -G https://api.anthropic.com/v1/organizations/analytics/connectors \
    --data-urlencode 'filter[]=connector_name:{value}' \
    -H "Authorization: Bearer $ANTHROPIC_API_KEY"
```